**Q: I heard the RingCentral plugin for Claude automatically emails whoever I just talked to on the phone. Is that right?**

Not quite, because sending is optional. The skill in question is call-followup-email, one of the skills included in the RingCentral plugin in the Claude marketplace. It turns a recent RingEX phone call into a drafted follow-up email, and that draft can optionally be sent.

To get there, call-followup-email pulls the call from your RingEX call history. It then resolves who was on the other end of the line and what their email address is. The skill's product is therefore a draft based on a recent call, with sending as a further step that may or may not be taken.